**Passing a version, betas or a workspace ID when uploading a file to the Claude API**

A version string, a list of beta values and a workspace ID can each travel as a header on a file upload to the Claude API. The version string goes in `anthropic-version`, the array of `AnthropicBeta` values goes in `anthropic-beta`, and the workspace ID string goes in `anthropic-workspace-id`. All three are declared optional on the beta method that accepts them, Upload File at `POST /v1/files`.